**"Auto mode classifier transcript exceeded context window"**

Claude Code shows this message when the conversation is too long for auto mode's classifier request and Claude Code can't compact it on its own:

```text
Auto mode classifier transcript exceeded context window — falling back to manual approval (try /compact to reduce conversation size)
```

In an interactive session, auto mode falls back to a normal permission prompt for that action, and you approve or deny it manually. Run `/compact` as well, which reduces the conversation size so that subsequent actions fit within the classifier window again.